An engineer opens a repository, sees a long manual inlined into every Claude API request and wants to say what removing it would save. If that code is the only evidence, with no usage reports, logs or bill total, no exact number should be written down. The engineer can call input cleanup the "largest" opportunity and another change "medium" or "small", or give each an order-of-magnitude band. Sizes expressed this way are called relative buckets, the unit for a pure code read.